**`file_expired`**

`file_expired` is an error code of the Claude API's Download File endpoint (`GET /v1/files/{file_id}/content`, beta Files API), returned with HTTP status 404. It stands apart from the endpoint's other five specific codes, which all use status 400. The code is delivered in the response body as the value of `error.details.error_code`.